**Troubleshooting: "Where do I do that for the Claude API?"**

These entries are for organizations that are building with the Claude API and cannot find where a setup task is done. All three lead to the Claude Console, the place where an organization with a Console account manages its API setup. Access to the API is subject to the Commercial Terms of Service.

**Problem: I am ready to build, but I have no API key.**
Keys for the Claude API come from the Claude Console. Go to the Console and create one. If your organization has no Claude Console account yet, creating that account is how organizations begin with the API.

**Problem: I was asked to arrange payment for our API use and don't know where to go.**
The task you are looking for is setting up billing, and it belongs to the Claude Console. You set up billing for the Claude API in the same Console that you use to create keys.

**Problem: I want to try Claude out and see how it responds to my ideas.**
Use the Workbench. It is the area of the Claude Console where users experiment with Claude.

**Problem: A teammate mentioned the Workbench, and I can't tell how it relates to the Console.**
The Workbench sits within the Claude Console. Creating API keys and setting up billing are Console tasks, and the Workbench is the Console's place for experimentation.